A flight status page can change from one moment to the next, which makes it a case for skipping the fetch cache of the Claude API's web fetch tool. A user's explicit request for fresh content is the other such case. Outside those two situations, leave the cache in use. To bypass it, declare `web_fetch_20260309` or a later version of the tool and set `use_cache: false`.